At a hackathon, Lucía's team is building an Android app for debate clubs, and she wants one button that sets up five side rooms and confirms that it worked. The Zoom plugin's breakout rooms reference shows the Zoom Android Meeting SDK doing this through the creator helper, which comes from the breakout room controller's `getCreatorHelper()`. Calling `createBreakoutRoom(5)` creates five rooms and returns an error code, and the example compares that code with `SDKError.SDKERR_SUCCESS` before logging success. When Lucía wants a room with a particular label instead of a batch, `createBreakoutRoomWithName` takes the name as a string.

```kotlin
val creator = boController?.getCreatorHelper()

val error = creator?.createBreakoutRoom(5)  // Create 5 rooms
if (error == SDKError.SDKERR_SUCCESS) {
    Log.d("Breakout", "Rooms created")
}

creator?.createBreakoutRoomWithName("Engineering")
```